Cutting an agent's transcript or letting its performance degrade: Anthropic described this as the choice developers face once a production agent, working on complex tasks and producing many tool results, exhausts its effective context window. Anthropic gave that problem as its reason for launching context management on the Claude Developer Platform on September 29, 2025. Context management has two parts, context editing, which clears stale tool content, and the memory tool, which preserves information across sessions.